Which agent reference should a new Claude Managed Agents session use in TypeScript? If the ID alone is enough, pass `agent: agent.id` to `client.beta.sessions.create`. If the agent's version should be named as well, pass `agent: { type: "agent", id: agent.id, version: agent.version }`. A run that needs a different model, system prompt or tool list than the agent defines can override `model`, `system` or `tools` for that single session, and the form of `agent` that does this is called `agent_with_overrides`.